Linking organizations for Enterprise Frontier Safeguards (EFS, in beta) on Claude Platform happens after approval. A company applies from one Claude organization and adds the others afterward. If customers are served from a separate organization, that organization submits the application and the internal organization is linked later. In the meantime, the Verification Portal (Anthropic's site for applying to programs) should stay unopened from the internal organization, since opening it can block the link.